Fetch the employee directory, loop over each person, request that person's claude.ai chats: this is how a hotel group's export service works today, and new hires are missed until the directory copy refreshes.

The Compliance API's chat list (Claude Enterprise organizations only, scope `read:compliance_user_data`) makes the directory step unnecessary. With `user_ids[]` left off, the query is organization-wide and includes every chat that the key covers, with no user lookup beforehand. Adding `order_by=updated_at` sorts by last update time.

```bash
curl --fail-with-body -sS -G \
  "https://api.anthropic.com/v1/compliance/apps/chats" \
  -H "x-api-key: $ANTHROPIC_COMPLIANCE_ACCESS_KEY" \
  -H "anthropic-version: 2026-10-21" \
  --data-urlencode "order_by=updated_at" \
  --data-urlencode "limit=100"
```

This combination is the recommended way to export chats and keep an export current. A single paginated loop picks up new chats, chats with new messages and chats deleted in claude.ai, for every user, without enumerating users first.